Enterpret in Claude is built for Product, CX and support teams. According to its Claude marketplace listing, every insight links back to the real customer conversations behind it. The listing also says that no dashboards or query language are needed, and sums up the way of working in two words: "Just ask."